Three engineers run a bike-share app, and pull requests sit for days because nobody has time to read them. They want a bot that reads the changed code and improves it in place instead of leaving comments.

Claude's text editor tool suits products that work directly on a code base. It supports a code review system in which Claude reviews code and makes improvements, or a debugging assistant that diagnoses and fixes issues. In the Python SDK:

```python
client = anthropic.Anthropic()

response = client.messages.create(
    model="claude-opus-5-6",
    max_tokens=1024,
    tools=[
        {
            "type": "text_editor_20250728",
            "name": "str_replace_based_edit_tool",
        }
    ],
    messages=[
        {
            "role": "user",
            "content": "Review billing/fares.py for logic errors and fix them.",
        }
    ],
)
```

The bot executes Claude's commands in the team's environment. It should name file paths explicitly, back up files before edits, and run tests afterward.